**Q: Do I need to turn reasoning on when I call Claude Mythos 5? I never set anything, and I'm worried I've been running without it.**

You haven't been. Thinking on Claude Mythos 5 is adaptive and always on. "Adaptive" means the model decides for itself how much thinking a request gets.

Your influence over that comes through the effort parameter, which steers how much the model thinks. On the Claude API, the default effort for Claude Mythos 5 is `high`, so requests that never set the parameter have been running at `high`. That default belongs to this model and doesn't hold everywhere: Claude Opus 5.6, Claude Sonnet 5.6 and Claude Haiku 5.5 default to `medium`.